**New to Go and AWS: all I was given is a Bedrock token string and a region. Is that enough to build a Claude client?**

It is. A bearer token authenticates to Amazon Bedrock instead of AWS credentials. With the Anthropic Go SDK, wrap the string in `bedrock.NewStaticBearerTokenProvider`, set it on an `aws.Config` together with the region, and give that config to `bedrock.WithConfig`:

```go
import (
	"github.com/anthropics/anthropic-sdk-go"
	"github.com/anthropics/anthropic-sdk-go/bedrock"
	"github.com/aws/aws-sdk-go-v2/aws"
)
// ...
	cfg := aws.Config{
		Region:                  "us-west-2",
		BearerAuthTokenProvider: bedrock.NewStaticBearerTokenProvider("your-bearer-token"),
	}
	client := anthropic.NewClient(
		bedrock.WithConfig(cfg),
	)
```

The `aws` package comes from `github.com/aws/aws-sdk-go-v2/aws`. For Claude models numbered 4.6 or lower, such as `us.anthropic.claude-opus-4-6-v1`, pin the last major SDK version before API version `2026-10-21`. Those models don't support that version on Bedrock, and sending it can return a 400 error.